To finish a half-completed unlink without disturbing a connection that the customer created afterward, revoke connections one by one. Take every `connection_id` that was in your store before the failure and send a revocation request for it to `auth.claude.com`, which works at any time. In Linked billing (Claude Platform OAuth, beta), this is the remedy when `POST /v1/user_profiles/{id}/unlink` on the Claude API answers `503`, a status meaning that some connections might not have been ended.